openpyxl, the Python library that Anthropic's xlsx skill uses for creating and editing workbooks, writes formulas as strings with no cached values. Until the file is recalculated, any reader that relies on cached values sees `None` in each formula cell. The skill lists `pandas`, `load_workbook(data_only=True)` and most previewers as such readers. Because of this, the skill (in the anthropics/skills repository) makes recalculation mandatory whenever a file contains formulas.